A failed or pending PayPal transaction above 200 in the business's currency gets flagged in the pulse report of Anthropic's Small Business plugin. The same part of the report totals completed settlements for the last 7 days and compares them with the 7 days before, for PayPal and likewise for Square. An owner who has connected both sees a combined figure and a figure for each. Stripe can contribute too if connected. The business-pulse skill calls this section Revenue & Sales.